**`org_limit` in a WorkspaceRateLimitValue**

`org_limit` is a field of each WorkspaceRateLimitValue, the per-limiter object inside `limits` in the Claude API's List Workspace Rate Limits response. It gives the organization-level value for the same limiter type, for reference. The field is a number or `null`, and it is `null` when the organization has no limit configured for that limiter type, as in this sample with an illustrative `value`.

```json
{
  "org_limit": null,
  "source": {"type": "workspace"},
  "type": "requests_per_minute",
  "value": 50
}
```